**Q: For re-ranking, I assumed Claude has to write the chunks back out in the new order so I can use them. Isn't that how it works?**

It doesn't have to, and doing so is inefficient. When Claude re-ranks search results, meaning it reorders them by relevance to the user's question, asking for full text chunks leaves you waiting while Claude copies large amounts of text. Assign each text chunk a unique ID ahead of time instead. Include each ID with its chunk in the prompt, and ask Claude to return just the IDs in the correct order. The Python re-ranker in the Claude Academy course "Claude with Amazon Bedrock" works this way: it puts each chunk's ID in a `<document_id>` tag beside its text and reads back a list of `document_ids`.